**The merge phase started right after thread 7 finished. Case closed?**

*Chatty version: I lined up event times from a Claude Managed Agents (beta) dynamic workflow run, and it really looks like everything was stuck behind one thread.*

It's a plausible guess, but the times can't confirm it. Event timings show when each phase and thread ran. They leave out what the workflow made them wait for, so two things happening back to back doesn't tell you that one was blocked by the other. That dependency is written in the workflow the agent started the run with. Once the work is done, ask the agent to print it, which costs a paid turn, and check the printed phase names against `workflow_run.created` before you change the agent or your code.